`explanation` is a string-or-null field on each entry of `outcome_evaluations` in a Managed Agents session object (beta Claude API). It contains the grader's verdict text from the most recent evaluation of the outcome, the goal set by a `define_outcome` event. Its content depends on the verdict: for `satisfied` it explains why the criteria are met, for the intermediate `needs_revision` it says what is missing, and for `failed` it says why the outcome is unrecoverable.